**Making Claude weigh options before answering**

Some tasks call for Claude to work through several options and considerations first and produce its final response only afterward. A prompt can bring this about by giving the model a sequence of specific steps, such as brainstorming several ideas and then picking the most interesting one. Instructions of this kind are called process steps in Claude Academy's course Claude with Google Cloud's Vertex AI.